Marta maintains a COBOL billing system and has started Claude Code with function hooks turned on, expecting a visual map of progress beside the transcript. Nothing has appeared, and she wants to know what she is missing.

The code-modernization plugin's live progress pane is an early-access feature that loads only with the flag:

```sh
CLAUDE_CODE_ENABLE_FUNCTION_HOOKS=1 claude
```

With the flag set, the pane opens by itself when three conditions hold together: Claude Code is using the fullscreen layout, the terminal is at least 144 columns wide, and the workspace has an `analysis/` directory, where the plugin's commands write their findings. Marta's workspace already has that directory, but her window is only 120 columns wide, so the pane is held back. In a window of 144 columns or more it opens without being asked. When she wants the space back, the **hide** button at the top of the pane closes it.